Someone who wants to look through over ten years of Product Hunt launches, weigh one tool against another by what the community wrote about them, or spot startups that deserve research can do so in Claude. The same person can also create and manage their own launches there. The Claude marketplace plugin covering these four jobs is called Product Hunt, and its listing address is claude.com/marketplace/plugins/product-hunt.